**How to generate a Zoom Meeting SDK JWT signature in Node.js**

Each Zoom Meeting SDK join requires a JWT (JSON Web Token) signature, which authenticates the application to use the SDK. Create it on the server from your SDK Client ID and Client Secret. The bot authentication reference in the Zoom plugin for Claude, part of Anthropic's knowledge-work-plugins repository, gives this example using the `jsrsasign` library:

```javascript
const KJUR = require('jsrsasign');

function generateSignature(sdkKey, sdkSecret, meetingNumber, role) {
  const iat = Math.round(Date.now() / 1000) - 30;  // 30 seconds ago
  const exp = iat + 60 * 60 * 2;                    // 2 hours from iat

  const payload = {
    sdkKey: sdkKey,
    mn: meetingNumber,
    role: role,
    iat: iat,
    exp: exp,
    tokenExp: exp
  };

  const header = { alg: 'HS256', typ: 'JWT' };

  return KJUR.jws.JWS.sign('HS256',
    JSON.stringify(header),
    JSON.stringify(payload),
    sdkSecret
  );
}
```

1. **Supply the identifiers.** `sdkKey` holds the SDK Client ID, `mn` holds the meeting number to join, and `sdkSecret` is the Client Secret used for signing.
2. **Pick a role.** A `role` of 0 joins as a participant, meaning an attendee. A `role` of 1 joins as host, which requires being the meeting owner or having the host key.
3. **Set the times.** In the example, `iat` is 30 seconds in the past, `exp` is 2 hours after `iat`, and `tokenExp` equals `exp`.
4. **Shorten the lifetime.** As a best practice, the plugin's reference recommends generating the signature just before joining, with `iat` set 7200 seconds (2 hours) in the past and `exp` set 10 seconds in the future. The token is then short-lived for security, and it still meets Zoom's requirement that `exp - iat` be at least 2 hours.